# Questions and answers: regions and model IDs for Claude Desktop on 3P on Amazon Bedrock

**Where does an administrator enter these settings?**
They go in the in-app configuration window, opened on an evaluation device from **Developer > Configure Third-Party Inference…**. Choose **Bedrock** as the **Inference provider** in the **Connection** section, then complete the connection fields in the **Bedrock credentials** card.

**Which setting decides where inference requests go?**
The **AWS region** field, whose key is `inferenceBedrockRegion`, sets the region of the Bedrock runtime endpoint. It is a string and has existed since version 1.2581.0.

**Is the AWS SSO region the same thing?**
No. `inferenceBedrockSsoRegion`, a string added in 1.6259.0, holds the home region of IAM Identity Center for in-app AWS sign-in. The two are set independently, for example `us-west-2` for inference and `us-east-1` for Identity Center.

**How are models identified?**
Each **Model list** entry under **Models** is an Amazon Bedrock inference-profile ID, such as `us.anthropic.claude-sonnet-5`.

**Can the model list be skipped?**
Yes, when the credential is a bearer token or a credential helper (an executable that prints a bearer token at runtime). Those are the two cases where the list is optional.

**What changes in AWS GovCloud (US)?**
Two things change in a `us-gov-*` region. Inference-profile IDs begin with `us-gov.` where other examples show `us.`, so an entry copied from a `us-west-2` deployment needs its prefix replaced. The hosts to allow through the firewall are the FIPS endpoints. Check AWS's list of models by region to confirm that the Claude model you want is offered in your region.